The Make plugin for Claude, according to its Claude marketplace listing, takes recurring work that a user notices while in Claude and turns it into Make automations and AI Agents. The listing states that these automations and agents keep running in the cloud once they have been built. This description of the plugin's purpose is the listing's own claim.